**Orion plugin for Claude: main use cases?**

There are four. The first is preparing for client meetings. The second is capturing follow-ups after those conversations. The third is prioritizing the opportunity pipeline, meaning the set of business opportunities an advisor is tracking. The fourth is turning reports into talking points. All four draw on the plugin's connections to Orion Connect, which is Orion's portfolio accounting solution, and Redtail, which is Orion's CRM. Orion's marketplace listing sums them up as "prep for client meetings, capture follow-ups, prioritize your pipeline, and turn reports into talking points."